`grep`, `glob` and `bash` cover search and shell work in `agent_toolset_20260401`, the prebuilt toolset of Claude Managed Agents. `grep` performs text search using regex patterns. `glob` does fast file pattern matching with glob patterns. `bash` executes bash commands in a shell session. They are three of the toolset's eight built-in tools, and each can be enabled or disabled individually.